Hannah manages IT for an architecture firm, and several architects want Claude to search their work mail and project files. One of them pays for his own Pro plan and asks whether he can skip her and sign in alone.

He can't. Using the Microsoft 365 connector with a work or school account requires the organization to set it up first. On every Claude plan, including Pro, a Microsoft Entra Global Administrator has to approve the connector for the firm's Microsoft organization. On Team and Enterprise plans there is a second job: an Owner or Primary Owner adds the connector in Claude. So the architect on Pro needs the Entra approval before his work account connects. If the firm is on Team or Enterprise, Hannah arranges both steps, one with the Claude Owner or Primary Owner and one with the Entra Global Administrator.